Extra high effort, written `xhigh`, is the best setting for most coding and agentic use cases on Claude Opus 4.8 and the level to try first for them. It is a value of the effort parameter, which tunes intelligence against token spend. Running at `xhigh`, or at `max`, calls for a large max output token budget so the model can think and act across its subagents and tool calls. Begin at 64k tokens and tune from there.